**MCP and Skills Compared**

Anthropic's guide to building skills for Claude separates two things that work together. An MCP server connects Claude to an outside service, while a skill is a folder of instructions that teaches Claude how to work with that service. The guide explains the pair with a kitchen analogy. MCP is the professional kitchen, giving access to tools, ingredients and equipment. Skills are the recipes, step-by-step instructions on how to create something valuable. With both in place, users can accomplish complex tasks without needing to figure out every step themselves.

| | MCP | Skills |
|---|---|---|
| Role | Connectivity | Knowledge |
| Relation to the service | Connects Claude to it (Notion, Asana, Linear, etc.) | Teaches Claude how to use it effectively |
| Contribution | Real-time data access and tool invocation | Workflows and best practices |
| Question answered | What Claude can do | How Claude should do it |
| Kitchen equivalent | The kitchen | The recipes |

The guide treats the two as layers. A builder who already has a working MCP server has done the hard part, it says, and skills go on top, recording the workflows and best practices that the builder already knows so Claude can apply them consistently. For the integration's users, the guide lists four results of adding skills: a lower learning curve, best practices embedded in every interaction, consistent and reliable tool usage, and pre-built workflows that activate automatically when needed.